**Mocking MCP tools for a whole eval suite**

To stand in for an MCP server's tools across all cases of a Claude Code plugin eval, write the result of each tool as the body of a `<tool>.md` file. One agent can answer several tools if you add `_server.md`. Real tool descriptions and schemas come from a saved `tools/list` response in `_tools.json`; both of those files are optional. Content pulled in with `{{file:fixtures/...}}` is kept in `fixtures/`. `claude plugin eval` (v2.1.269 and later) finds all of this in the optional directory `evals/mocks/<server>/`.